# Design note: moving a tunnel dashboard off the Admin API's Get Tunnel

## Current state

An internal dashboard shows details of MCP tunnels. It gets them from Get Tunnel on Anthropic's Admin API, `GET /v1/organizations/tunnels/{tunnel_id}`, a deprecated beta endpoint that will be removed after a migration window.

Each successful call yields a `BetaOrganizationTunnel` object. The example 200 response for the endpoint has the fields `id`, `display_name`, `domain`, `workspace_id`, `type`, `created_at` and `archived_at`, with values such as these:

| Field | Example value |
|---|---|
| `id` | `tnl_01Hx9Kp2RtQvMn3sWbYdLcF8` |
| `display_name` | `"Production"` |
| `domain` | `a1b2c3d4.tunnel.anthropic.com` |
| `workspace_id` | `wrkspc_01AbCdEfGhJkLmNpQrStUvWx` |
| `type` | `"tunnel"` |
| `created_at` | `2024-10-30T23:58:27.427722Z` |
| `archived_at` | `2024-11-01T23:59:27.427722Z` |

## Target state

The dashboard will call `/v1/tunnels` on the Claude API. Besides the path, two settings change.

1. **Beta header.** The `anthropic-beta` value `mcp-tunnels-2026-05-19` is replaced by `mcp-tunnels-2026-06-22`.
2. **Scope and token.** The `org:manage_tunnels` scope gives way to `workspace:manage_tunnels`, and a WIF token carries the new scope.

## Sequencing

As an existing integration, the dashboard can keep its present header and scope while the migration window is open, which leaves time to obtain the WIF token before switching. The field table above describes the deprecated Admin API response, so the fields that the dashboard displays should be checked against what `/v1/tunnels` returns as part of the switch.